The Schwab Advisor Services connector for Claude has four list tools named for preferences and authorizations. They are among the 24 tools shown in its Claude marketplace listing, and the connector they belong to provides read-only access to information available through Schwab Advisor Center, within the user data access permissions set by the advisor's firm:

```
schwab-as-list-costbasis-preferences
schwab-as-list-document-preferences
schwab-as-list-preferences-and-authorizations
schwab-as-list-standing-authorizations
```